Code for a comic-book translation service calls Claude from three places: a translator's laptop, a CI pipeline that runs nightly tests, and a third-party spreadsheet add-on with a single field for a secret. The team lead wonders whether one credential should serve all three.

On Claude Platform, the credential is picked by where the code runs.

On the laptop, which is the developer's own machine, the way in is to sign in with Anthropic's CLI, `ant`.

In the CI pipeline, the choice is Workload Identity Federation. The same choice applies to a server that has an identity provider.

The spreadsheet add-on is the exception. It needs a key, so neither of the other methods works, and that is the case for a Developer API key. The service ends up with three credentials, and only the add-on holds a key.